Claude Code v2.1.229 marks the change in how non-interactive mode handles whitespace-only messages. Earlier versions forwarded a prompt made of spaces, tabs, or newlines to the API, and the API rejected the request with a 400 error. Starting with v2.1.229, Claude Code refuses the message without sending it. For `claude -p`, the error begins `Error: Input contained only whitespace.`